Every autumn a university fundraising office runs phone drives to alumni through Zoom Contact Center. Its systems administrator wants to launch, review, change and remove those drives from a script.

Zoom Contact Center's API handles these as outbound campaigns. The Zoom plugin's granular scopes reference, found in Anthropic's knowledge-work-plugins repository under `partner-built/zoom-plugin`, assigns them the resource `outbound_campaign` and four OAuth scopes (permission strings that endpoints require):

```
contact_center:write:outbound_campaign:admin   create a campaign
contact_center:read:outbound_campaign:admin    get or list campaigns
contact_center:update:outbound_campaign:admin  update a campaign or its status
contact_center:delete:outbound_campaign:admin  delete a campaign
```

Two details shorten his list. Listing campaigns uses the same read scope as getting one, and changing a campaign's status uses the same update scope as editing the campaign itself.